**Q: When would anyone bother mixing SDK rendering with raw frames in a Zoom Meeting SDK app on Windows?**

This mix is called the hybrid approach, and the Meeting SDK (Windows) skill of the partner-built Zoom plugin in anthropics/knowledge-work-plugins describes several uses. The main meeting window can use SDK rendering, which is efficient and easy, while the app simultaneously captures raw frames to record with watermarks. A specific participant can be popped out into a custom-rendered window. Computer vision can be applied to one participant's feed while the others display normally. Keep in mind that in a hybrid app, raw pixel access and custom filters or effects apply to the selected users.